**Allow Auto mode** in the Enterprise Admin Console has a side effect when turned off. In Claude Code's Auto mode and plan mode, Auto mode's check ignores a broad allow rule such as `Bash` in the computer's managed settings and checks each command itself. Turning the field off, or setting `permissions.disableAutoMode` in the console's JSON, stops that check, and the broad rule then lets Claude Code run commands without asking. An ask rule in the JSON brings the prompt back. The computer's `permissions.allow` applies after sign-in from Claude Code 2.1.337.